**Q: My manager asked what quality we gave up by picking a cheap Claude configuration. The cost search never ran the expensive one. How do I answer?**

Run a declared quality probe. A cost-reduction walk over model × effort cells (model and effort combinations) never fires the expensive corner by construction, so a migration that passes early doesn't learn what the top tier at high effort would have bought.

To measure that ceiling, run one quality-reference cell: either the top-right cell of the grid (top tier, high effort) or the frontier tier above the grid at low effort. Keep it outside the cost walk and mark it as a quality reference in the plan. Most teams want this number once, and the probe is skippable on a tight budget.